A museum's exhibitions team moved its work into the new projects experience in Claude Enterprise. The next morning the museum's data developer sees nothing about those projects in his usage export, although the team insists it was busy all day.

His export calls the classic project usage endpoint of the Claude Enterprise Analytics API, and that endpoint reports classic projects only. The new projects have their own endpoint. On November 30, 2026, the Analytics API began reporting daily usage of the new projects experience, in beta for Claude Enterprise organizations, at:

```
GET /v1/organizations/analytics/projects
```

He adds a call to this endpoint for the exhibitions team's projects and keeps the classic call for departments that still use classic projects. A report that covers both kinds of project draws on both endpoints.